**Q: Cloud thread in my Claude project is missing a CLI tool I have locally. Fix?**

Install the tool in the cloud environment's setup script. In Projects (public beta on Pro, Max, Ultra, Team, and Enterprise plans), every new cloud thread starts in the project's cloud environment, and that environment's setup script installs things before Claude starts. Command-line tools and packages both belong there.

The thread can't find your copy because cloud threads don't have tools that are installed only on your machine. Cloud threads use a default environment until you pick one in **Project settings > Environment**, so check which environment the project uses before you edit a setup script.